A user might upload a financial document and pull out its key metrics, trends and patterns; that is data extraction and analysis. Generating and customizing charts, or comparing several metrics, is visualization creation. Asking questions about the data, requesting a particular visualization or getting a detailed explanation is interactive analysis. These three task types are the usage examples given for Anthropic's Claude Financial Data Analyst quickstart.